**Need an egress allowlist of Compliance API paths. Linked Console org, Enterprise Frontier Safeguards, parent hasn't turned compliance on. What goes in it?**

While the parent organization's Compliance API is off, only these Claude Compliance API endpoints work for your organization:

| Feature | Path |
| --- | --- |
| Activity Feed, including Access Transparency events | `GET /v1/compliance/activities` |
| Flagged messages | `GET /v1/compliance/review/items/{item_id}` |
| Transparency log | everything under `/v1/compliance/transparency_log/` |
| Safety Cases and Safety Notices | everything under `/v1/compliance/review/cases` and `/v1/compliance/review/notices` |

Each of them works only with a credential restricted to your organization. Flagged messages are read with an access token instead of a key. Every other Compliance API endpoint, such as those for users, chats or files, returns an error until the parent turns the API on.